`CMA_SANDBOX_WORKSPACE_KEEP=0` in `.env` is a temporary rollback setting for self-hosted Claude Managed Agents on Docker Compose: it turns off idle cleanup, which deletes idle sessions' `/workspace` files. To undo it, open the `.env` of the release that is running and restore the value that you noted. If you added the line just for the rollback, delete it. Sessions past the limit can lose their files within minutes of applying it, so copy wanted files first.